A retro-game emulator project accepts contributions from anyone who forks it. Its maintainer, tired of setting up Claude API access per repository, has typed one wildcard for the whole GitHub organization into the access rule.

That rule is a Workload Identity Federation (WIF) federation rule: its `match` block determines which GitHub Actions runs can exchange their identity token for an Anthropic access token. A `subject_prefix` of `repo:your-org/*` on its own matches every repository in the organization. Without a `ref` constraint it also matches `pull_request` runs triggered from forks. Anyone able to open a pull request against a matching repository could obtain a federated Anthropic token.

The `match` block should have the narrowest scope that fits the use case. For pushes to `main` in one repository:

```json
"match": {
  "subject_prefix": "repo:your-org/your-repo:ref:refs/heads/main",
  "audience": "https://api.anthropic.com",
  "claims": {
    "repository_owner": "your-org"
  }
}
```